**`approle`, `kubernetes`, `token_file`: set exactly one**

`approle`, `kubernetes` and `token_file` are the login methods for a HashiCorp Vault `secret_store` on a self-hosted Claude Managed Agents server, and the block takes exactly one of them.

- `approle` suits Docker Compose, a host, or the server Helm chart.
- `kubernetes` is only for a Kubernetes install of your own whose server pod has a service account token.
- `token_file` covers any other Vault login method. Vault Agent runs beside the server and writes its token to the named file, for example `/run/vault/token`.